During code review, Wei flags a colleague's Model Context Protocol (MCP) client. A server asked it to include extra context in a model request, the client never advertised support for that, and it did not reject the request. Wei remembers a proposal saying an error was mandatory.

The proposal is SEP-1577, created on 2025-09-30, and that rule was struck out. It had said `sampling/createMessage` MUST throw an error when `includeContext` is `"thisServer"` or `"allServers"` and `clientCapabilities.sampling.context` is missing. The final SEP does not require that error.

A similar rule did stay: the method MUST throw an error when tools or `toolChoice` are defined but `clientCapabilities.sampling.tools` is missing. Servers also SHOULD still avoid those two `includeContext` values. Before closing the review, Wei checks the current MCP specification, which is the authority.